**I know Claude's MCP App tokens have names like `color-background-primary`. How do I actually write that in my stylesheet?**

Put two dashes in front of the token name and wrap it in `var()`. Claude's host client delivers its style tokens to MCP Apps as CSS custom properties, so `color-background-primary` becomes `var(--color-background-primary)` and `border-radius-md` becomes `var(--border-radius-md)`.

```css
.my-app {
  background: var(--color-background-primary);
}

.card {
  border-radius: var(--border-radius-md);
}
```

The same pattern applies across the token families, whether you are reading a color, a font size such as `var(--font-text-md-size)`, or the border width `var(--border-width-regular)`.